# A first request to Claude in Rust

An engineer building a greenhouse monitoring daemon in Rust plans to have Claude write daily plant reports. Before wiring up sensor data, she wants the smallest program that sends one message and prints the answer.

With the Anthropic Rust SDK (beta), that takes three steps: create a client, build the request parameters, and await the call.

```rust
use anthropic::{
    Client,
    types::messages::{MessageCreateParams, MessageParam, Model},
};

#[tokio::main]
async fn main() -> anthropic::Result<()> {
    let client = Client::from_env()?;

    let params = MessageCreateParams::builder()
        .model(Model::ClaudeOpus5_6)
        .max_tokens(1024)
        .messages([MessageParam::user("Hello, Claude")])
        .build();
    let message = client.messages().create(params).await?;
    println!("{}", message.text());
    Ok(())
}
```

`Client` comes from the crate root `anthropic`, while `MessageCreateParams`, `MessageParam` and `Model` live in `anthropic::types::messages`. The `#[tokio::main]` attribute runs the async `main` on the Tokio runtime, and the `anthropic::Result<()>` return type lets `?` pass SDK errors up.